# What the skill does and what a person does: the Claude for Manufacturing morning report

The daily-production-report skill in the Claude for Manufacturing plugin (a reference implementation in anthropics/claude-plugins-official) draws a line between preparing information and acting on it. It is read-only: it reads, computes, prices and proposes, and writes nothing to any system of record. The skill gives that as the reason Chain 3, the plugin's overnight run, is safe unattended.

| Matter | The skill's part | The person's part |
|---|---|---|
| Reschedule proposal | Drafts it | The scheduler accepts or rejects it |
| Breakdown diagnosis carried into the report | Keeps it labelled advisory | The label changes only if the record's contract says a technician confirmed it |
| Sharing to Teams, mail or Slack | Says it does not post and gives paste-ready text | Pastes the text where it belongs |
| Exceptions | Lists each one needing someone in "Today's actions" | The owner role takes the next step |

On sharing, the rule is strict: no send tool is called even where one exists, there is no offer to post later, and the report is still produced in full.

The "Today's actions" rows make the handover visible. Each gives the issue, the impact, the next step, the owner role and a type. A *decision* is genuinely waiting on an approval, such as a reschedule move for the scheduler. An *investigation* has to be found out first, such as an unknown work order. An *observation* needs no action today. The owner is the role the source data names, or *"suggested: <role>"*; a person's name the data does not hold is never used. If no approval is pending, the report states *"No decisions waiting today."* A reschedule, a reserved capacity or a root cause is never presented as already approved.